**Hooks in Claude Agent SDK permission evaluation**

Hooks are the first step Claude Code runs when Claude requests a tool in the Claude Agent SDK. A hook has the power to deny the call outright, and otherwise it can pass the call on. Returning `allow` from a hook does not bypass the next two steps: deny rules and ask rules are evaluated regardless of what the hook returned.